# Worked example: one morning briefing in Cowork

An operations lead uses Cowork, a workspace in Claude, with Slack and Notion connectors and with Claude in Chrome added for dashboard access. A good briefing prompt states the structure wanted and defines what is urgent, so the lead writes:

```
I need my morning briefing. Pull from Slack and Notion, and visit my team dashboard: https://metrics.acme-corp.com/ops-team
Structure it as:
- Urgent items from the dashboard (anything red or trending down)
- Slack threads where I'm mentioned — read the full threads for context
- Threads I'm not in but should probably know about based on my current tasks
- Tasks due this week and anything blocking them
For urgent items, pull the deeper context: who's involved, what's been discussed, what's still unresolved.
```

Claude returns a structured briefing arranged by priority, and related findings from different platforms are merged into single items. One alert says pipeline velocity is down 15% this week and links it to a #sales thread about two deals slipping to next quarter. Another item notes that Lisa tagged the lead in #ops-team about the vendor contract renewal, which relates to a Notion task due Friday.

Wanting to know what is driving the drop, the lead asks: "Tell me more about the pipeline velocity drop. Pull the full thread from #sales, any related tasks, and what's been discussed about those slipping deals." Cowork gathers the related threads, tasks and history behind that number.

Next comes a reply: "Draft a response to Lisa's vendor contract thread. I want to confirm we're moving forward but need to flag the budget dependency." Cowork writes the draft from the thread history, the related tasks and the lead's current priorities.